**Q: A colleague told me the Orion plugin only has list and get tools for workflows, with nothing for starting one. Is she right?**

She is missing one tool. The Orion by Gravity plugin for Claude, listed in the Claude marketplace as an autonomous AI analyst, provides four workflow tools: `list_workflows`, `get_workflow`, `get_workflow_results` and `run_workflow`. Three of them match her description, since their names begin with `list_` or `get_`, but `run_workflow` is in the set as well.

The verb differs from the one used for metrics in the same plugin. A workflow has `run_workflow`, whereas a metric has `execute_metric`. The results tools follow a shared pattern, with `get_workflow_results` for workflows and `get_metric_results` for metrics.